To keep chats tidy, the maker of a chess-coaching app fixes typos in a student's earlier messages before resending the history to the Claude Messages API. The app uses thinking and passes Claude's thinking blocks back each turn. The developer expected, at worst, to lose the prompt cache for a turn, yet some requests now fail with a 400 error.

On Claude models with preserved thinking, editing carries this larger risk. After an edit to the tools, the system prompt or an earlier message, a request that sends thinking blocks back can get a 400 error.

The app should resend earlier messages, tools and the top-level system prompt unedited. When instructions must change, it can append a mid-conversation system message (`{"role": "system"}`) on a model that supports one, which also keeps the cached prefix matching. Claude Sonnet 5 lacks that option.